HTTPS is required for signing in to the console of a self-hosted Claude Managed Agents server, with two exceptions: `localhost` and `127.0.0.1` permit sign-in over plain HTTP. For every other address, the console, which is the server's browser interface, has to be served over HTTPS. You get there by putting a proxy that terminates TLS in front of port 8400.